**"Node version not supported" in Claude Code**

The message "Node version not supported" indicates that the installed Node is older than Claude Code accepts. Claude Code requires Node 18 or later, and an outdated version can also show up as a silent crash on launch. Check which version you have:

```bash
node -v
```

If it is older than 18, install a current version through nvm:

```bash
nvm install --lts
```